# Pairing Notes: "I Updated It, So Are We Done?"

Two engineers are tightening an existing agent in Claude Managed Agents on Amazon Bedrock (beta) so that a person approves its tool calls.

**Ines:** I read the agent and sent an update with `{"type": "always_ask"}` on the toolset and on each `configs` entry showing something else. Finished?

**Tomas:** Read it back first. If an entry still shows another policy, update again with `always_ask` on that entry. Both updates replace `tools`, so each has to resend whatever you want to keep there.

**Ines:** Could I skip the awkward entries instead?

**Tomas:** An entry you leave out is dropped. Its tool then follows the toolset's settings, and that includes whether it's enabled.

**Ines:** What about an entry I send with no policy at all?

**Tomas:** It's saved with the toolset's policy from that request, which here is `always_ask`.

**Ines:** Our MCP toolset, the one backed by an AgentCore Gateway, accepted every name I typed.

**Tomas:** Acceptance tells you nothing. A name in that toolset's `configs` matching no tool produces no error. A tool you intended to disable can remain enabled, and under `auto` or `always_allow` a call you wanted held can go through unapproved. Recheck the names any time the gateway's targets or tools change.

**Ines:** Our nightly job passes its own tools when it starts a session.

**Tomas:** That override replaces the agent's tools. It needs `always_ask` too, on `default_config.permission_policy` and on each `configs` entry naming another policy.

Field names vary by SDK: Java and PHP use `defaultConfig.permissionPolicy`, while C# and Go use `DefaultConfig.PermissionPolicy`, `Configs` and `Tools`.